Tomás is building a Claude-based assistant for a landscaping business. Each new conversation starts from nothing, so he has been pasting a text file of client notes at the top of every prompt. The file keeps growing, and he has to update it by hand.

What he wants is an agent with persistent memory, meaning knowledge that lasts beyond one conversation. The Claude Cookbook recipe "Memory & context management with Claude", published in May 2025, shows how to build AI agents with persistent memory using two features together: Claude's memory tool and context editing. It is listed under Tools and Agent Patterns at platform.claude.com/cookbook. Tomás can work through that recipe to see how the memory tool and context editing are used, then adapt the approach in place of his hand-maintained notes file.